Batch processing on the Claude API is a submit-and-poll workflow. An application first submits its requests to the batch API endpoints, following the batch request format. It then polls for results, which means checking repeatedly until they are available. An integration with the batch API therefore has two parts, a submission step and a polling step.